# Design note: an internal tool that denies Connector Requests

**Purpose.** The tool lets IT staff turn down members' requests for directory connectors through the Claude API's Connectors API, using `POST /v1/organizations/connector_requests/{directory_connector_id}/deny`. The API is in beta and requires `anthropic-beta: ce-connectors-2026-09-16`. It works for Claude Enterprise organizations only, which rules out Claude Platform (Claude Console) organizations and organizations with HIPAA readiness enabled.

**Attribution.** The tool authenticates with an Admin API key that has the `write:connector_requests` scope. A denial records that key as `resolved_by` and carries one new `resolution_id`. Since the key, and not the staff member at the keyboard, is what gets recorded, the tool keeps its own note of who pressed the button, stored next to the `resolution_id` from the response.

**Error handling.** HTTP status alone is too coarse, because two of the endpoint's codes share `400`. The tool branches on `error.details.error_code`:

- `connector_request_approved` (400): show that the request is approved and cannot be denied.
- `too_many_connector_requests` (400): show the code to the operator.
- `sandbox_egress_restricted` (403): show the code to the operator.
- `block_not_recorded` (503): repeat the call, since members were denied but the block on further requests was not recorded.

A default branch handles the Claude API's general HTTP errors, which this endpoint can also return.

**Partial progress.** The tool never reports a `503` as a rollback. The endpoint's steps take effect independently, denied members stay denied, and repeating the call completes the work.